**How to check the caveats on a quote built from an incomplete intake form**

When the claude-for-manufacturing plugin's `quote-build` skill works from an intake form with gaps, the intake form contract requires each gap to show up in the output. Go through the form and confirm the matching statement is present.

- **Null `payment`, `freight`, `packaging` or `liability`.** The quote should use the plant's standard for that commercial term, list the assumption under exclusions, and retain the row in the missing register, the list of fields the customer never stated.
- **Null `revision` on a line that has a drawing.** The assumptions must name the revision as unknown, with the missing-register row kept; otherwise the line is not quoted.
- **An `ambiguous_register` entry on a field the quote depends on.** Expect one value to be used and named, with the competing value spelled out.
- **One `quantities` entry where the customer asked for breaks.** The available quantity is quoted along with a statement that breaks were not captured.
- **No quantity, or null `material`.** That line is blocked while the others are quoted, and the output lists what was blocked and why. A line whose `line_bid_decision` is `declined` is also left out, shown as not quoted by the estimator's decision.
- **`geometry_path` of `A`.** No design step ran, so the customer quote must say the price on that line is a ROM and not a firm quote.
- **No `geometry_path` (a version 5 form).** `rfq-to-quote` classifies the line itself from `source_documents` ahead of the design step and must report having done so.
- **`inquiry_state` of `stale`.** The inquiry has gone stale waiting on the customer. Either the exclusions name the unanswered questions or no quote is made; stale is never read as declined.